At a restaurant booking service, staff approve or refuse an agent's reservation changes. A host approved a table move, but nothing changed in the booking system. The developer also wonders whether the agent learns why another move was refused.

In Claude Managed Agents (beta), the answer to a paused call is a `user.tool_confirmation` event with `result` set to `"allow"` or `"deny"`. Allowed tools run, but a custom tool is one that the application executes itself. After approval, the booking service has to perform the table move and send the result back to the session.

A denied tool does not run. The agent receives a tool result saying that the call was rejected, including the `deny_message`, so a note such as "Table 4 is held for a party" reaches it. The session continues once all blocking calls are resolved, so an unanswered call keeps it waiting.